A product manager has test results for a change that point in no clear direction, and she wonders what someone else did at the same fork. The as-tool example run in anthropics/single-agent-loop-kit, made on 2026-10-09, records such a moment.

After the support-desk example's `diagnostics` subagent was turned into a tool call, the check-in did not settle on keep, fix or revert. It proposed a way to settle the matter: four more repetitions of tasks t01 and t10 on both variants, baseline and v1, 16 conversations in all. The person chose that option, and `plan/PLAN.md` records it as asked for by the person. After the extra runs, the person kept the change. It stays on its branch, and the other three items on the worklist were not started.